**Managed settings and the MDM templates in the Claude Code repository**

Claude Code is Anthropic's agentic coding tool, used in the terminal, in an IDE, or by tagging @claude on GitHub. Its settings follow a precedence order. Managed settings delivered through a mobile device management (MDM) tool or through Group Policy occupy the top of that order, and users cannot override them.

The anthropics/claude-code GitHub repository includes a directory, `examples/mdm`, with example templates for this kind of deployment. The templates cover four tools: Jamf, Iru (Kandji), Intune and Group Policy. The directory's README presents them as starting points that each deployer adjusts to fit local needs.

Although the file formats differ, the content is the same throughout. Each template encodes one minimal example, the setting `permissions.disableBypassPermissionsMode`. An administrator who wants fuller example configurations finds them in the sibling directory, which the README refers to as `../settings`, while the settings reference holds the full list of keys.

The README attaches a warning to the templates: "These examples are community-maintained templates which may be unsupported or incorrect. You are responsible for the correctness of your own deployment configuration." The templates therefore carry no guarantee of support or accuracy, and whoever deploys the settings answers for whether the final configuration is right. Complete documentation on managed settings and settings precedence is at https://code.claude.com/docs/en/settings#settings-files.